Compaction, the step in Claude Code that `/compact` runs on a conversation, changed in version 2.1.333 (November 30, 2026). Three kinds of content stopped being re-attached once a compaction finishes: uploaded files, downloads and saved tool results. That content is still within reach, because Claude can read any of it again at the point when it is needed.